A finance reviewer at a ticket-resale marketplace is suspicious of a speed study on its Claude API listing checker. Were the criteria picked after the numbers came in? Did the study overspend? Why did some mixes of changes vanish early?

The report from a measured Claude API latency search, where many changes are weighed on an eval, adds two sections to the standard latency report.

**The rules written beforehand** gives the decision rules set down in advance, with the budget approved and what was spent. That handles the reviewer's first two questions.

**Combinations by configurations** handles the third. A combination is a set of changes switched on together, and a configuration is one mix of model, effort and thinking. This section shows what the first pass (one interleaved run over the same tasks) dropped, the number on which it was dropped, and what was left out.